# Customers who apply to Anthropic for EFS

The standard way for a platform to onboard a customer to Enterprise Frontier Safeguards (EFS) opens with three steps: checking eligibility, creating and marking a user profile, and waiting for Anthropic's approval. A user profile is the record that represents the customer to Anthropic. Some platforms are told by Anthropic that their customers apply directly, and for them a separate flow replaces those three steps.

The platform still has preparation to do. It accepts the EFS terms when it sets up its organization, and an earlier acceptance of the zero data retention (ZDR) terms doesn't remove that obligation. A platform with a non-promptable offering also checks which customers it can serve with EFS before it sends out any links.

Onboarding one customer begins with the user profile. A customer who has none gets a new one with `access_type` set to `application`. The field is spelled `accessType` in Java and PHP, `AccessType` in C# and Go, and `--access-type` in the CLI. A customer who serves Claude to their own customers needs two user profiles.

Next, the platform sends the customer the instructions titled "Apply from a vendor's link". When the customer is ready, the platform creates an enrollment link for the user profile that covers the customer's internal use. That link is skipped if the customer says they already linked that profile.

Throughout the application, and until the last onboarding step, the platform serves the applicant as a customer without EFS.